# Making Claude Code artifacts match your brand

An artifact is a live, interactive web page that Claude Code publishes from a session to a private URL on claude.ai. The feature is offered on Pro, Max, Ultra, Team, and Enterprise plans. These steps get your product's colors, fonts, and spacing onto those pages.

**1. Collect your design tokens.** Tokens are the named color, typography, and spacing values that your design system reuses.

**2. Write them down where Claude can find them.** The project's CLAUDE.md works, and so does a theme file in the repository. Location matters because Claude searches the project for an existing design system first, and only then picks a palette, typography, and layout of its own.

```markdown
## Design system

- Colors: primary #1a4d8f, accent #f59e0b, surface #f8fafc
- Typography: Inter for body, JetBrains Mono for code
- Spacing: 8px scale, 6px border radius
```

Neither this heading nor this layout is mandatory. Any clear list of colors, fonts, and spacing does the job.

**3. Ask for the artifact as usual.** You don't have to repeat the tokens in the request.

```text
Build a dashboard artifact of last week's deploy failures by service and keep it updated as you investigate.
```

**4. Override the tokens in the prompt when one page should look different.** Claude ranks the three sources of visual decisions in this order:

1. Your prompt
2. The project's design system
3. Claude's own choices

With the file above in place, the dashboard's primary color comes from your tokens rather than from a palette Claude picks. If your prompt names another primary color, the prompt wins over both the tokens and Claude's preference.